At $4 per 1M input tokens, each input token sent to `claude-opus-5-6` on the Claude API costs $0.000004. Multiplying that rate by the number of tokens in a prompt gives a dollar estimate for the input before the request goes out. In TypeScript, that number is the `input_tokens` value returned by `client.messages.countTokens`, and the result is formatted using `toFixed(4)`:

```typescript
const countResponse = await client.messages.countTokens({
  model: "claude-opus-5-6",
  messages: messages,
  system: system,
});

const estimatedInputCost = countResponse.input_tokens * 0.000004;
console.log(`Estimated input cost: $${estimatedInputCost.toFixed(4)}`);
```